**Obtaining a co-browsing session object**

A form page needs a session object before it can listen for co-browsing events. The Zoom plugin's Form Completion Assistant quick start, in Anthropic's knowledge-work-plugins repository, gets one from an initialization callback that is passed `success`, `session` and `error`. Only on success does it store the session and attach handlers through `session.on(...)`. The Zoom Cobrowse SDK call that supplies all this is `ZoomCobrowseSDK.init`, shown with one of those handlers:

```javascript
let sessionRef = null;

ZoomCobrowseSDK.init(settings, function({ success, session, error }) {
  if (success) {
    sessionRef = session;

    session.on("agent_left", () => {
      showBanner("Support agent has left");
      trackEvent("form_assistance_ended");
    });
  }
});
```